**Q: The "How is Claude doing?" question in Claude Code keeps showing up. Can I get rid of it, or at least see it less?**

Both are possible. Those prompts are session quality surveys, and setting the environment variable `CLAUDE_CODE_DISABLE_FEEDBACK_SURVEY` to `1` disables them. Put it under the `env` key of a settings file such as `~/.claude/settings.json` so that it applies every time `claude` runs:

```json
{
  "env": {
    "CLAUDE_CODE_DISABLE_FEEDBACK_SURVEY": "1"
  }
}
```

For the second option, leave the variable unset and use the `feedbackSurveyRate` setting, which sets a sample rate for the surveys instead of disabling them outright.